The roll-forward skill of the month-end-closer plugin in anthropics/financial-services specifies what supports the first and last lines of its schedule. For the beginning balance it accepts either the prior-period close package or the general ledger (GL) balance at the prior-period end date. For the ending balance it names one support only, the GL balance at the period-end date.